**Q: Once Claude Fable 5 hands work to another agent, I figured its job is to wait and collect the result. Is that what I should write in the prompt?**

No. A delegation instruction for Claude Fable 5 gives it three jobs. It passes independent subtasks to subagents (the helper agents it dispatches), it carries on with its own work while they run, and it steps in when a subagent drifts off track or lacks context it needs. Waiting passively would drop the second and third jobs. Two sentences cover all of it:

```text
Delegate independent subtasks to subagents and keep working while they run. Intervene if a subagent goes off track or is missing relevant context.
```

The word "independent" sets the condition for what gets handed off.